The brand-guidelines skill in anthropics/skills, Anthropic's GitHub repository of skills for Claude, gives Anthropic's brand typography as a pair of fonts. Headings are set in Poppins and body text is set in Lora. Each has a fallback, meaning a substitute font used when the preferred one is unavailable: Arial stands in for Poppins, and Georgia stands in for Lora.